**Our managing partner wants to know what's in Anthropic's legal deployment guide before we spend time on it. Does it help us choose between the products and plan the rollout?**

It addresses both. Anthropic's deployment guide for the legal industry, introduced on May 15, 2026, covers each Claude product, the connectors and practice-area plugins purpose-built for legal work, and a three-phase adoption plan that Anthropic said teams could run right away. For choosing among products, the guide includes a product matrix that shows when to use Chat, Claude Cowork, the Claude Microsoft 365 add-ins, and Claude Platform. Anthropic said it put the guide together to help leaders chart their rollout.